**Verification checklist for a `wag` credential**

`wag` credentials, which carry workload authorization grants (beta) in Claude Managed Agents, are verified from inside a session that references their vault:

1. Send a message that can't be handled without one of the MCP server's tools.
2. Confirm the tool call if it needs approval.
3. Search the session's events for `agent.mcp_tool_result` containing the tool's output.
4. Where the MCP server has logs or a dashboard, make sure the call is listed under the expected agent.